**Deny rules that outrank a plugin's permission hook in Claude Code**

When a plugin's permission hook and a command's deny rules disagree, the deny rules were given priority in one Claude Code command as of version 2.1.327, dated November 17, 2026. Calls that the hook did let through were flagged, making them visible to whoever ran it. That command is `claude plugin eval`.